The assertion scheme of the clinical-note-extract skill, in Anthropic's anthropics/healthcare repository, treats its three axes (`presence`, `temporality` and `experiencer`) as independent of one another. As a result, the skill's assertion-classes reference says, there is "No precedence rule, no information loss." Its illustration is the phrase "mother denied prior MI", which moves all three axes off their defaults and is coded as:

```
{presence: absent, temporality: historical, experiencer: family_member}
```